The RSVPify connector for Claude can build a branded event page. Its Claude marketplace listing illustrates this with a sample prompt: "Create a new event website for our Q1 leadership summit on March 12 in Chicago, brand-fetched from acme.com, with a two-question RSVP form." In that request the branding comes from the company's web domain, and the registration form is limited to two questions.